Access Transparency leaves out a customer's requests to Claude Models on Google Cloud (Google managed). The exclusion is relevant to organizations setting up Enterprise Frontier Safeguards (EFS), the beta feature on Google Cloud's Agent Platform that holds encrypted copies of covered prompts and responses in the project's Cloud Storage buckets. Those organizations should not count on Access Transparency for such requests.